**API keys and data privacy in custom skills**

API Keys and Data Privacy are two of the security considerations that the Claude Cookbook lists for custom skills, the packages of instructions and scripts you create for Claude. The first rule is absolute: never hardcode credentials in a skill. The second says not to include sensitive data in skill files. Both apply to what you put inside the skill's folder, including SKILL.md and any scripts.